**Q: Our legal team has firm views on which clauses we accept and which go up the chain. How would Claude's contract review ever know those?**

You teach them to Anthropic's pre-built Legal plugin for Claude in a customize session, started with **Edit with Claude** from the plugin's menu. Connect your document store, then share your standard positions by clause type: what's acceptable, what's negotiated, and what's escalated. As reference material, give Claude past redlines and your fallback clause library.

Two skills show the result. `/review-contract` flags deviations against your positions using your severity labels. `/triage-nda` screens against your defaults for term, jurisdiction, and carveouts. Without customizing, those skills remain generic templates, so do this step and save the plugin.